**Q: Our Salesforce connector in Claude Tag is on for all of Slack. How do I cut it down to just the sales channels?**

Take the credential off the **Slack** row, then add back the places that need it.

1. Go to **Organization settings > Claude Tag**, select the **Claude's connectors** tab under **Claude's access**, and open the connector's page.
2. Under **Assign access**, open the picker in the **Slack** row's **Access** column and clear the credential's checkbox.
3. Click **Add place** and choose a workspace or channel under **Where**. Check the credential filled in under **Credential**, which you can change if the connector holds several, and click **Add**. Repeat for each place.
4. Click **Save changes**.

Adding a workspace covers every channel in it, so pick individual channels here. **Assign access** can't move a credential that a bundle holds along with other access.